"Concrete Poetry" and "Chromatic Language" are two of the example design philosophies (aesthetic movements) in canvas-design, a visual art skill for Claude in Anthropic's anthropics/skills repository. "Concrete Poetry" communicates through monumental form and bold geometry, using massive color blocks, sculptural typography and Brutalist spatial divisions, and is summed up as Polish poster energy meets Le Corbusier. "Chromatic Language" makes color the primary information system, with small sans-serif labels, and is described as Josef Albers' interaction meets data visualization.